**Q: I've got my first Seedance clip, seg1.mp4, from QuickDesign. How do I pull the voice out of it, and do I need to host the file somewhere before reusing it?**

The QuickDesign skill's voice-continuity workflow, which reuses segment 1's audio as the voice reference for later Seedance 2.0 R2V (reference-to-video) segments, extracts it with the CLI:

```bash
quickdesign video extract-audio seg1.mp4 -o seg1-audio.mp3
```

Raw ffmpeg serves as the fallback:

```bash
ffmpeg -y -i seg1.mp4 -vn -acodec libmp3lame -q:a 2 seg1-audio.mp3
```

Hosting isn't needed. When you give `--reference-audio` a local path, such as the `seg1-audio.mp3` produced by either command, the QuickDesign CLI uploads the file automatically.